Once Claude asks for a tool and the Claude API response stops with `"tool_use"` as its `stop_reason`, the work shifts to the calling application. The client reads which tool Claude named and what input Claude supplied, then runs the tool code on its own side. Claude still needs the outcome, so the client returns it in a new message. Per the evaluation set in the Claude Cookbook RAG (retrieval augmented generation) guide dated July 2, 2024, that message contains a content block of type `tool_result`.